**On the first turn I send the whole catalog. From turn two onward, can I send just the search tool and whatever Claude found?**

No, the full set goes out each time. In tool search on the Claude API, `defer_loading: true` decides what reaches Claude's context window. It has no effect on what your request must carry: every tool's complete definition, deferred ones included, belongs in the `tools` array on every request.

The API uses those definitions on the server for two jobs. It runs the search against them, and it expands `tool_reference` blocks (the pointers to discovered tools that a search returns) into the full definitions Claude reads. So build the array once, with the search tool plus all deferred definitions, and pass the same array on each turn.